Skills that come from MCP servers (apart from claude.ai connectors) work in Claude Code from v2.1.331, or from v2.1.347 when running on a cloud provider. An administrator on a Team or Enterprise plan, or on a cloud provider, enables them by writing `false` to a key in managed settings, while `true` switches them off. That key is `disableDirectMcpSkills`, and user or project settings files cannot set it.